# How to set up the build for a GTK app on the Zoom Video SDK (Linux)

The partner-built Zoom plugin in Anthropic's knowledge-work-plugins repository includes a guide called "SDK Wrappers and GUI Integration". Among other things, it shows how to build a Linux desktop app with a GTK interface on top of the native Zoom Video SDK. The setup has three steps.

**Step 1: install the system packages.** On Ubuntu or Debian the guide uses three `sudo apt install` commands covering six packages:

```bash
sudo apt install build-essential cmake
sudo apt install libgtkmm-3.0-dev libsdl2-dev
sudo apt install libasound2-dev libcurl4-openssl-dev
```

**Step 2: let CMake find the libraries through pkg-config.** The `CMakeLists.txt` first loads the PkgConfig module, then looks up three modules, `gtkmm-3.0`, `sdl2` and `alsa`, under the prefixes `GTKMM`, `SDL2` and `ALSA`. Every lookup is marked `REQUIRED`.

```cmake
find_package(PkgConfig REQUIRED)
pkg_check_modules(GTKMM REQUIRED gtkmm-3.0)
pkg_check_modules(SDL2 REQUIRED sdl2)
pkg_check_modules(ALSA REQUIRED alsa)
```

**Step 3: link the executable.** The sample program is named `SkeletonDemo`. It links against the three library variables and against the Zoom Video SDK itself:

```cmake
target_link_libraries(SkeletonDemo
    ${GTKMM_LIBRARIES}
    ${SDL2_LIBRARIES}
    ${ALSA_LIBRARIES}
    ${CMAKE_SOURCE_DIR}/lib/libvideosdk.so
)
```

The last entry differs from the others. The native Zoom library is not located through pkg-config; it is given as a file path, so `libvideosdk.so` has to sit in the `lib` folder under the CMake source directory. Note also that `libcurl4-openssl-dev` appears in the install commands, although the CMake lines shown here do not mention curl.